Partial sentences, paraphrased words and wrong timing are the faults that QuickDesign's Claude skill attributes to captions that Seedance (offered in the QuickDesign CLI as Seedance 2.0) burns in from a prompt. The skill describes them as pixel-burned hallucinations that don't match the audio. A subtitle endpoint that transcribes the generated audio with real speech recognition is its alternative, reached through `quickdesign video subtitle`. For this reason the quickdesign skill, published in anthropics/claude-plugins-community, forbids Claude from asking Seedance for captions in the prompt.